Copy.ai's tools, powered by Claude, reduced workloads for marketing teams by enabling them to produce four times the output for a quarter of the cost, according to Anthropic's case study of the go-to-market AI platform. The case study added that this efficiency helped companies save resources in two ways: it decreased the need for expensive outsourcing, and it reduced overhead costs associated with content production.